Every time the integrations team at Lena's company finishes a plugin, they ask her to submit it to Anthropic's directory, the catalog of plugins and connectors inside Claude. She is an Owner of their Enterprise organization and would like the engineers to handle this themselves.

Who may submit depends on the plan. On Pro, Max, and Ultra, a developer submits from their own account and has no role to check. On Team and Enterprise, an Owner can submit, which is why the requests reach Lena. Enterprise adds a way to delegate: an Owner can grant the **Directory** permission to other members through a custom role. Lena opens **Organization settings > Roles** at claude.ai/admin-settings/roles, uses a custom role that carries the **Directory** permission, and gives it to the engineers. A Team or Enterprise member without one of these roles has to ask an Owner.